**Before resetting any passwords**

An engineer testing a ferry timetable assistant sees that the local server has lost touch with its data store, and his first impulse is to change credentials. He is running self-hosted Claude Managed Agents on one machine with Docker Compose, for development, and the readiness check answers `not_ready` with the `database` check marked `failed`.

That result covers two different problems. The PostgreSQL database may have rejected the server's login, with a wrong password as one possible reason. Alternatively, a connection that was already open may have broken. The server log tells them apart:

```bash
docker compose logs -f cma-server
```

A rejected login points him toward the credentials, while a broken connection means the password is the wrong thing to chase. If neither appears in the log, his next step is to check that the server can reach the database at all.